Leila leads a mobile team. Her Claude project has a forgettable name, she repeats "target the develop branch" in every task, and she wants to choose which model does the coding separately from the one she talks to.

All of this sits in the General section of **Project settings**. In Projects (public beta on Pro, Max, Ultra, Team and Enterprise), Claude coordinates from the project conversation and starts a thread for each task. Leila opens the settings from the gear in the project header, at claude.ai/code or in the desktop app, and uses four entries:

- **Name and icon** sets how the project appears in the sidebar.
- **Coordinator** sets the model for Claude in the project conversation.
- **Threads** sets the model and effort level for new threads.
- **Project instructions** holds standing rules that every new thread receives, which is where her branch rule goes.